A cybersecurity executive finds that AI drafts get her facts right but miss her contrarian take on them. She wants a tool that remembers how she thinks from one week to the next.

Pressmaster, a startup built on the Claude Platform, addresses this with what it calls the Twin, a personalized knowledge model of each user. The Twin grows over time from interviews, voice recordings, uploaded materials and every interaction the user has with the platform. When content is needed, Claude reasons across the Twin so the draft reflects the user's particular angle on the facts as well as the facts themselves. The Twin sits at the center of Pressmaster's product, which replaced a static questionnaire because the team needed something that improved the more it learned about a person.